**Wrong-element clicks versus poor accuracy in Claude computer use**

Wrong-element clicks and consistently poor accuracy are separate symptoms in Claude's computer use tool, with separate fixes. The first usually traces to an ambiguous instruction or to visually similar elements nearby. Positional prompts, which say where the element sits ("the blue Submit button in the bottom-right"), address it, as does breaking the interaction into smaller steps. The second suggests that the resolution is too low. For that case, 1280x720 is the baseline worth trying.